**Why a colleague's deck behaves differently**

A sales manager turned off automatic opening of the Claude pane in a shared PowerPoint deck. It worked for most of the team, but one colleague, whose Claude add-in has a different add-in ID, saw no change, and another couldn't find the control.

In Claude for M365, the **In this file** switch under **Auto-open Claude** sets `Office.AutoShowTaskpaneWithDocument` in the file. That value applies to everyone who opens the deck with an add-in carrying the same add-in ID. Add-ins with other IDs each hold a separate value, so the first colleague has to change the switch in his own add-in and save the file.

The second colleague had opened the deck read-only, where the add-in hides **In this file** and leaves the setting untouched. Otherwise every install shows the switch and writes the value, even installs where Office doesn't support automatic opening.